**Q: I'm in the Claude Console's Connect workload wizard with the Microsoft Entra tile selected, and I can't find anywhere to set the maximum token lifetime. Am I missing a field?**

There is no such field during creation. The **Microsoft Entra** tile creates the federation issuer with `max_jwt_lifetime_seconds` set to `7500`. That is too low for Azure managed identity tokens, which can carry up to 24 hours between `iat` and `exp`.

Complete the wizard first. Then open the **Issuers** tab on the Workload identity page (`platform.claude.com/keys/workload-identity`), edit the issuer, and raise `max_jwt_lifetime_seconds` to `86400`. You can also make the update through the Admin API. Managed identity workloads need this change for the Workload Identity Federation exchange with the Claude API.